**Should I strip `cited_text` before resending conversation history?**

*Chatty question, sorry! Our Claude API assistant has citations enabled and long conversations. Every reply carries big `cited_text` strings. I figured we pay for those when they're generated and then again each turn, so I was about to write code that deletes them. Worth it?*

There are no tokens to save there. `cited_text`, the quoted passage attached to each citation, is excluded from output tokens when the response is produced. It is also excluded from input tokens when you pass it back on a later turn.

The reason is how citations get made: the model writes them in a standardized internal format, and that output is then parsed into location indices and the quoted text. The quote is supplied as a convenience, which keeps the feature very efficient on output tokens.